**canvas-design, from Request to Delivered Files: A Timeline**

The canvas-design skill in Anthropic's anthropics/skills GitHub repository gives Claude an ordered path from a user's request for a poster or artwork to the files that are handed over.

**First, the philosophy.** Claude writes a design philosophy, the aesthetic direction that the artwork will express. It runs 4-6 paragraphs, is poetic, avoids repeated points and is saved as a .md file. It leaves out the intention of the art, so it reads as though it could apply anywhere.

**Next, the subtle reference.** Before any canvas work begins comes a step the skill marks as critical, "deducing the subtle reference." Claude identifies the subtle conceptual thread in the original request. That topic becomes a niche reference embedded within the art itself, which the skill describes as "not always literal, always sophisticated."

**Then, the canvas.** With the philosophy and the conceptual framework established, Claude aims for work of museum or magazine quality. The default is one page, highly visual and design-forward, in PDF or PNG form, with more pages only when the user asks for them. The skill advises generally using repeating patterns and perfect shapes. If the piece includes text, Claude is to use different fonts, search the `./canvas-fonts` directory, and download whatever fonts are needed. Typography should be part of the art, and for abstract work the font is brought onto the canvas instead of being typeset digitally.

**At the end of the canvas step, the output.** The result is a single downloadable .pdf or .png file, accompanied by the .md file that holds the design philosophy used.